Someone without a Claude account can still use Claude inside Outlook by connecting through a third-party platform, a path on which the Claude for Outlook add-in is generally available. Someone who relies on a Claude plan needs Pro, Max, Team, or Enterprise, where the add-in also has general availability. A person on the Free plan does not get Claude for Outlook through that plan.